**Why a beta feature asks for something extra in the request**

A capability that has not yet joined the standard Claude API has to be opted into. Take a multistep research pipeline whose executor model should get course corrections from a stronger model: this relies on the advisor tool, which is still in beta, so its Messages API requests carry `advisor-tool-2026-03-01`. That value is an example of a beta header, the Claude Platform mechanism for reaching experimental features and new model capabilities ahead of their inclusion in the standard API.